A regional furniture retailer runs its order-management system on .NET, and the team wants to add a helper that drafts replies to customer emails about delayed deliveries. One engineer has started sketching a home-made wrapper around raw HTTP calls to Claude and wonders whether that plumbing needs to be written at all.

It does not. The Anthropic C# SDK is a library that gives applications written in C# convenient access to the Claude API, so the retailer's .NET code can work with a client object and typed request parameters. The SDK also includes `IChatClient` integration for .NET applications. The team adds the `Anthropic` package from NuGet and creates the client:

```csharp
using Anthropic;

AnthropicClient client = new();
```

Email-drafting requests then go through `client.Messages.Create`, which takes a `MessageCreateParams` object describing the model, the token limit and the messages.